Financial services and coding are the two areas in which learners get exercises on complex prompts near the end of Anthropic's course on prompting Claude with Amazon Bedrock. Before those exercises, the same chapter covers writing a complex prompt from scratch for a chatbot and complex prompts for legal services. All four topics belong to Chapter 9 of the Prompt Engineering Interactive Tutorial - Bedrock Edition, titled Building Complex Prompts (Industry Use Cases).